A freelance web developer, Owen, has several plugins enabled in Claude Code. One of Claude's actions keeps being stopped with an error, and he plans to switch plugins off one by one to find the culprit.

He can read the end of the error instead. In Claude Code, a hook (a command that runs on an event) that exits with code 2 blocks the action it ran for, such as a tool call or a prompt. When the hook belongs to a plugin and its stderr is the blocking message, the error closes with this line:

```text
This hook comes from the <plugin> plugin.
```

That name tells Owen which plugin to disable or fix. Before v2.1.281, the error didn't name the plugin, so an older Claude Code version won't show the line.